A developer who wants to contribute to an open project without handing over copyright can do so in the Model Context Protocol (MCP) project. No assignment of copyright to MCP is demanded from a contributor or from any other copyright holder. Each new contribution stays with its copyright holder as an independent work of authorship, a rule that MCP participants acknowledge under the project's general policies.